**Where can I mount an uploaded dataset into an agent's sandbox?**

*Hi all! I'm sketching an agent that crunches a sales export and writes a chart. We haven't picked a hosting route yet, and Foundry is on the shortlist.*

What you describe is the Files API used with Claude Managed Agents, and it's available for all models on three platforms: the Claude API, Claude Platform on AWS, and Claude Models on Google Cloud (Anthropic managed). Microsoft Foundry (hosted on Anthropic) isn't one of them; only the Messages API is listed for files there.

On the three supported platforms, your export is mounted as a read-only session resource under `/mnt/session/uploads`. A chart that the agent writes to `/mnt/session/outputs/` can then be downloaded with the Files API.